A reliability engineer has a sensor export from one system and inspection records from another. A spike in one appears to line up with the rejects in the other, but he is unsure whether the two systems keep the same time.

Step 4 of the `inspection-to-capa` skill in Claude for Manufacturing addresses this. It tells Claude to read the prior tickets, inspection data and production history together, aligned onto one zone-aware timeline, and to verify the clocks before correlating anything.

Where alignment cannot be verified, Claude is to refuse to correlate and to say which conclusions survive anyway. Analysis that does not depend on time still runs, and the output states which findings are which. The engineer would therefore get no claimed link between spike and rejects from clocks that could not be aligned.